`instructions` is an optional field on a `memory_store` resource, the entry that attaches a memory store to the sessions of a Managed Agents deployment created with the beta Claude API's `POST /v1/deployments`. It carries guidance for the agent on how to use that particular store, set per attachment. The text is rendered into the memory section of the system prompt and can be at most 4096 characters long.

```json
{
  "type": "memory_store",
  "memory_store_id": "memstore_example1",
  "instructions": "Read past run notes here before starting, and add a short summary when finished."
}
```